**`tags` on both remote session endpoints**

`tags` holds labels, such as a cost code, that users at eligible Claude Enterprise organizations set on remote sessions they own outside a project. The Claude Compliance API list and messages endpoints both return it, formatted like a chat's `tags` object. One session's current tags are at `session.tags` in its transcript response. A single session with unreadable tags makes the whole request return a 503, so retry with backoff.

```json
"tags": {
  "cost_code": "CC-4410"
}
```